**Pairing rules for `claude-haiku-5-5` and `claude-sonnet-5`**

As executors (the top-level `model` of a request), `claude-haiku-5-5` and `claude-sonnet-5` share one set of advisors in the Claude API's advisor tool, which is in beta. The tool definition's `model` may be `claude-mythos-5-2`, `claude-fable-5-2`, `claude-mythos-5-1`, `claude-fable-5-1`, `claude-mythos-5`, `claude-fable-5`, `claude-opus-5-6`, `claude-sonnet-5-6`, `claude-opus-5-5`, `claude-opus-5`, `claude-opus-4-8`, `claude-opus-4-7`, `claude-sonnet-5-5`, `claude-sonnet-5` or `claude-haiku-5-5`. Neither executor accepts `claude-opus-4-6` or `claude-sonnet-4-6` as advisor; those pairs return `400 invalid_request_error`.